**No device push after a portal edit**

An IT administrator who edits a usage limit or a banner message for Claude Desktop users may expect to send an update through Intune, Configuration Manager, or Jamf. That step is unnecessary when the edit was made in the Claude for Government portal. Connected copies of Claude Desktop look for new configuration themselves, about every 10 minutes (about every 30 minutes before version 1.46388.1) and whenever the app starts, so the edit arrives without any work in the device management system.